GoMarble, listed in the Claude marketplace as a paid media agent inside Claude, supports scheduled monitoring. Its listing says that users can "set up agents that watch your accounts on a schedule." The same listing names Meta, Google, TikTok, LinkedIn and Microsoft Ads as the ad platforms that the plugin connects.